`server_tool_use` is a field nested in the `usage` object of a Claude API response, and it holds request counts for the web search and web fetch tools. It appears next to `input_tokens`, `output_tokens`, `cache_read_input_tokens` and `cache_creation_input_tokens`. Searches are reported as `web_search_requests` and fetches as `web_fetch_requests`. This response recorded one fetch:

```json
{
  "usage": {
    "input_tokens": 25039,
    "output_tokens": 931,
    "cache_read_input_tokens": 0,
    "cache_creation_input_tokens": 0,
    "server_tool_use": {
      "web_fetch_requests": 1
    }
  }
}
```